**Code Review's spend limit and the Claude Approvals check**

Code Review's spend limit affects Claude Approvals, the GitHub pull request check that reports who still has to approve. When Code Review reaches its limit for the organization or for a repository, a **Claude Approvals** check that needs Claude's review can stop passing. There are two ways forward: raise the limit, or wait for it to reset.